When an application built on the Claude API needs answers that suit its particular use case rather than generic ones, the developer has to control Claude's tone, style and approach. A math tutoring app, for example, calls for patient hints where a default reply would simply solve the problem. The Claude API feature that provides this customization of how Claude responds to user input is the system prompt.